An engineer at an online furniture store deleted the `enabled` line from a Slack channel's Terraform block, assuming the old value would stay in place. After the apply, the channel behaved according to the workspace's setting instead.

This is how the Claude Tag resources in Anthropic's Terraform provider work. (The Claude Tag API behind them is in beta, for Claude Enterprise organizations only.) A resource such as `anthropic_beta_claude_tag_slack_channel` declares the complete settings of one Slack channel, and a workspace resource does the same for one workspace. When a setting is omitted, Terraform clears it. An inherited value then takes effect, such as the workspace's value inside a channel. A channel's reply mode is the one exception: omitting it does not clear it.

To hold the channel at its own value, the engineer writes it explicitly:

```hcl
settings = {
  enabled = true
}
```